The advisor tool (beta) lets a faster executor model consult a higher-intelligence advisor model mid-generation. When Claude Haiku 4.5 is the executor, these advisor models are accepted: `claude-mythos-5-2`, `claude-fable-5-2`, `claude-mythos-5-1`, `claude-fable-5-1`, `claude-mythos-5`, `claude-fable-5`, `claude-opus-5-6`, `claude-opus-5-5`, `claude-opus-5`, `claude-opus-4-8`, `claude-opus-4-7`, `claude-opus-4-6`, `claude-sonnet-5-6`, `claude-sonnet-5-5`, `claude-sonnet-5`, `claude-sonnet-4-6` and `claude-haiku-5-5`. On the Messages API, the executor is the top-level `model` field and the advisor is the `model` field inside the tool definition.